**Approving a site ahead of time in Claude Code**

To stop approving fetches from the same site one at a time, Claude Code gives you two routes. When a permission prompt includes the option **Yes, and don't ask again for `<domain>`**, pick it. Otherwise, write a WebFetch allow rule into a settings file:

```json
{"permissions": {"allow": ["WebFetch(domain:example.com)"]}}
```

Checking that the approval took effect, and finding which settings supply it, happens in the dialog that `/permissions` opens during a session. Select the listed rule there to see its origin.